The key exists, but nobody outside the company can use it yet. That is where a developer of a Claude-based farm-equipment manual search tool stands, and she wants to let Anthropic in from the command line.

For customer-managed encryption keys (CMEK) with Google Cloud KMS, where Anthropic uses a customer-created key, she runs the gcloud CLI binding command twice, once per role:

```bash
gcloud kms keys add-iam-policy-binding <your-key-name> \
  --project=<your-project-id> \
  --location=<region> \
  --keyring=<your-keyring-name> \
  --member="serviceAccount:anthropic-cmek-client-us@gcp-anthropic-cmek-clients.iam.gserviceaccount.com" \
  --role=roles/cloudkms.cryptoKeyEncrypterDecrypter

gcloud kms keys add-iam-policy-binding <your-key-name> \
  --project=<your-project-id> \
  --location=<region> \
  --keyring=<your-keyring-name> \
  --member="serviceAccount:anthropic-cmek-client-us@gcp-anthropic-cmek-clients.iam.gserviceaccount.com" \
  --role=roles/cloudkms.viewer
```

Both commands are needed, and both bind to the named key. The member must be exactly this address, never one sent by email or chat. If her Google Cloud organization enforces domain restricted sharing, the grant is blocked until there is a project-level exception or Anthropic's Cloud Identity customer ID is allowed.